**If "Allow code review" is off, does that stop all Claude reviews in our organization?**

It doesn't stop all of them. The Compliance API reports that admin setting as the boolean `claude_code_review_enabled` in the effective organization settings, returned by GET `/v1/compliance/organizations/{organization_id}/settings`. It tells you whether Claude can review the organization's pull requests through Code Review. When the value is false, members can still start reviews from Claude Code.

A neighboring boolean, `claude_code_review_tips_enabled`, maps to the admin setting "Show tips on pull requests". That one reports whether Claude adds tips about Code Review to pull requests.